Runway and burn rate analysis is a job for which the example Chief of Staff agent in Anthropic's claude-cookbooks repository has a ready-made tool. The agent's context file, `claude_agent_sdk/chief_of_staff_agent/CLAUDE.md`, lists a quick calculator of financial metrics as an available script and gives its path as `./scripts/simple_calculation.py`. That calculator, offered to the agent for questions about runway and burn rate, is named `simple_calculation.py`.